**Q: We moved Claude Desktop to the Enterprise Admin Console and I figured telemetry would start off disabled, since inference goes to our own provider. Is it?**

No, both kinds start enabled. Essential telemetry (crash and error reports) and non-essential telemetry (product analytics) stay on until an administrator turns them off on the console's **Telemetry & updates** page. Using the admin console doesn't change the usual telemetry categories, keys, or egress hosts; they apply as they normally do.

There's one other way essential telemetry can end up off. In Claude Desktop 20.3155.0 or later, your organization's data terms can turn it off, and zero data retention is an example of such terms.